As finance controller at a travel company, Ingrid watches advertising spend closely. The marketing team wants to connect Claude to its ad accounts with the Toffu plugin, and she asks two things: can changes be made the moment it is connected, and does anything cap the money involved?

Toffu's listing on the Claude marketplace addresses both. First, all writes, meaning operations that change something rather than read it, are off until a workspace owner or admin turns on MCP write access in Toffu. Connecting the plugin does not by itself allow changes; someone in one of those two roles has to enable that setting. Second, server-side budget limits apply to every apply. An apply is a call to apply_change or apply_write, the tools that run a stored, previewed proposal, so each such call is subject to limits held on the server side.